**A teammate says the fix for thinking-mismatch 400s on Claude Opus 5.5 is just to let the API drop the blocks. Is he right?**

He is right that the option exists, and wrong that it fixes anything. Under preserved thinking, a replayed `thinking` block that no longer matches the conversation gets a 400 error from the Claude API by default when the check is enforced. `drop_block` is the opt-in alternative: the mismatched thinking is dropped and the request continues. Your harness still edits history, so the reasoning after the edit point is still unusable. The change is that a visible failure becomes a silent loss. It can also increase output tokens as Claude Opus 5.5 re-creates that reasoning. The fix is to find the edit and remove it or make it append-only where possible.